**Which endpoint takes a user out of a group in Claude Enterprise?**

*New admin here. I put an engineer in our incident-responders group during an outage and now need to reverse it over the API.*

Send a `DELETE` request to the membership path, which contains both the ID of the role-based access control (RBAC) group and the ID of the user:

```
DELETE /v1/organizations/rbac_groups/{rbac_group_id}/members/{user_id}
```

For group `rbac_group_01UvWxYzAbCdEfGhIjKlMn` and member `user_01AbCdEfGh`, that becomes:

```
DELETE /v1/organizations/rbac_groups/rbac_group_01UvWxYzAbCdEfGhIjKlMn/members/user_01AbCdEfGh
```

Do this once your incident management system shows the incident as closed. If you also raised the engineer's spend cap through the Spend Limits API, roll that change back too: restore the recorded cap, or delete the override if they had none before.